An agent that triages bug reports runs on the Claude API. It searches the codebase, reads logs and finally writes several paragraphs, from which a fragile parser extracts the severity, the owning team and a one-line summary. The last step is slow and most of the text is discarded.

For an agent, the tightest output shape is a tool that the model calls to submit its final answer. The tool's schema is the output format. The developer defines a submission tool whose schema has just three fields, for severity, team and summary, and instructs Claude to call it when the investigation is finished. The application reads the result from the tool call's input.

This shortens the wait because Claude writes tokens one at a time and the schema leaves little room for narration. An eval of past bug reports shows whether three fields carry everything that triage needs.